**Q: A user comes back after a two-hour lunch, or we move their chat to another workspace. Does the fallback model still pick it up directly?**

Don't expect it in either case. Sticky routing is the server-side fallback (beta) behavior on the Claude API that sends a conversation's later requests straight to the fallback model that answered. It is scoped to one workspace, and it lasts about 1 hour, measured from the latest request that it served, not from the original refusal.

Even inside that hour and workspace it is best effort, and the requested model can run again at any time. Write code that accepts an answer from either model, and read the response's top-level `model` to see which one produced the message.